**Type mismatch on `OfUserMessage` and `OfText`**

*The type names are right, I've checked them three times, yet Go rejects the struct literals I assign to these two fields. I'm building a user message for a Claude Managed Agents session.*

Check for the ampersand. In the Anthropic Go SDK's Managed Agents event unions, the variant fields (the ones starting with `Of`) take pointers, so each literal needs `&` in front of it:

```go
events := []anthropic.BetaManagedAgentsEventParamsUnion{{
    OfUserMessage: &anthropic.BetaManagedAgentsUserMessageEventParams{
        Content: []anthropic.BetaManagedAgentsUserMessageEventParamsContentUnion{{
            OfText: &anthropic.BetaManagedAgentsTextBlockParam{
                Text: "Review the auth module",
            },
        }},
    },
}}
```

While you're in there, look at the innermost field too. `Text` is assigned a bare string literal, with no `anthropic.String` wrapper around it. The finished slice goes in the `Events` field of `anthropic.BetaSessionEventSendParams`.